**Claude Tag channel removal is permanent**

Channel removal through the Claude Tag API, in beta for Claude Enterprise organizations, can't be undone. Two preparations come before the delete request. First, check the Slack channel in claude.ai, because removal also deletes configuration that the API doesn't show, such as the channel's list of plugins. Second, export any transcripts that must be kept. Those transcripts name the channel by its agent ID.